A developer at a travel company wants the assistant's remembered facts to be kept in storage that her team already runs. She needs to know what a storage layer must provide and what shape a remembered item takes.

Two modules in the `commerce_common` package of Anthropic's anthropics/commerce-agents repository answer this. That package holds the mechanisms shared by the repository's shopping agent and merchant agent.

`memory.py` holds the behavior: the `MemoryStore` contract, the write filter, `validate_fact`, extraction and `MemoryRuntime`. The `MemoryStore` contract is the part that concerns her storage question most directly.

`types.py` holds the data definitions: `MemoryFact`, `MemoryCategory` and `ClockContext`.

A sensible reading order is `types.py` first, for what a fact and a category are, and then `memory.py`, for the store contract, the write filter and `validate_fact`.